**My SubagentStop hook has `background_tasks` and `session_crons` in its input. Those are the subagent's own jobs, right?**

No, both describe the parent session. In the Python Agent SDK, `SubagentStopHookInput` is the input for `SubagentStop` hook events, and it defines the two fields this way:

- `background_tasks` has type `list[BackgroundTaskSummary]` and lists in-flight background work in the parent session.
- `session_crons` has type `list[SessionCronSummary]` and lists session-scoped scheduled tasks in the parent session.

Each is declared `NotRequired`, so either key can be missing from the input. Read them with a fallback, such as `input_data.get("background_tasks", [])`. For information about the subagent itself, look at `agent_id`, `agent_type` and `agent_transcript_path` in the same input.